The documentation for `anthropic_beta_external_storage` in the Anthropic Terraform provider states that a create also activates the storage. Activation is the moment at which Anthropic checks the bucket, which lives in the organization's own cloud account. For that reason, both the bucket and Anthropic's access to it have to be set up before the create. On Google Cloud Storage, access to a bucket takes 10 minutes to work after it is granted.